**Q: If assuming the role fails, doesn't the Claude apps gateway just fall back to the upstream's own credentials and call Bedrock anyway?**

No. When STS refuses or is unreachable for an Amazon Bedrock upstream with `assume_role` (Claude Code v2.1.281 or later on the gateway), the gateway doesn't send the request with that upstream's own credentials. It logs the STS error along with what to check, then tries the next upstream listed in `gateway.yaml`.

That next upstream deserves attention. A later upstream without `assume_role` would serve the request with its own credentials, so list one only if that is the outcome you want. To diagnose the failure itself, start with the logged STS error.